**Q: I'm pointing Claude for Excel at our own OpenTelemetry collector. Other exporters I've used want the full `/v1/traces` path. Should I put that in `otlp_endpoint`?**

No, leave the path off. For Claude for M365 (the Claude add-ins for Excel, PowerPoint, Word, and Outlook), `otlp_endpoint` is the collector's base URL. It must be a full URL that starts with `https://` and does not end in `/v1/traces`. The add-in builds the final paths itself: it appends `/v1/traces` for spans and `/v1/logs` for log records.

With this value:

```text
https://otel-collector.example.com
```

spans go to `https://otel-collector.example.com/v1/traces` and log records go to `https://otel-collector.example.com/v1/logs`. Custom collectors are available to Claude Enterprise organizations and to direct-provider deployments on Amazon Bedrock, Google Cloud Vertex AI, Microsoft Foundry, or an LLM gateway.